# Side by Side: The Calls Behind the Zoom Video SDK's Two Rendering Paths

According to the partner-built Zoom plugin in Anthropic's knowledge-work-plugins repository, a Windows app built on the Zoom Video SDK has two ways to show video, and they differ in quality, performance and capabilities. With the Canvas API, the SDK renders into your window handle (HWND). With the Raw Data Pipe, your code is given YUV420 frames and does its own rendering. Both begin from an `IZoomVideoSDKUser`.

| Step | Canvas API | Raw Data Pipe |
|---|---|---|
| Get the object | `user->GetVideoCanvas()` | `user->GetVideoPipe()` |
| Type returned | `IZoomVideoSDKCanvas*` | `IZoomVideoSDKRawDataPipe*` |
| Start | `canvas->subscribeWithView(hwnd, aspect, resolution)` | `pipe->subscribe(resolution, delegate)` |
| What you supply | A window handle, an aspect option and a resolution | A resolution and an `IZoomVideoSDKRawDataPipeDelegate` |
| Who draws | The SDK | Your code |
| Stop | `canvas->unSubscribeWithView(hwnd)` | `pipe->unSubscribe(delegate)` |

The canvas subscription is tied to a window, so the same `hwnd` both starts and ends it. `subscribeWithView` reports its outcome as a `ZoomVideoSDKErrors` value, which is `ZoomVideoSDKErrors_Success` when rendering has begun.

The pipe subscription is tied to a delegate, an object of your own class that the SDK calls back. The plugin's example names its delegate `renderer` and subscribes at 720P:

```cpp
pipe->subscribe(ZoomVideoSDKResolution_720P, renderer);
```

That class overrides two methods. `onRawDataFrameReceived(YUVRawDataI420* data)` is where each frame arrives. `onRawDataStatusChanged(RawDataStatus status)` reports changes in the stream's state, and the value `RawData_On` means that video has started.